**Q: I'm new to Zoom OAuth and setting up permissions for a meeting bot. Can one scope cover fetching both kinds of user token, or do they differ?**

They differ. The Meeting SDK bot authentication guide in the Zoom plugin (in Anthropic's knowledge-work-plugins repository) lists a separate required OAuth scope for each token:

| Token | Required Scope |
|---|---|
| ZAK Token | `user:read:zak` |
| OBF Token | `user:read:token` |

A ZAK (Zoom Access Key) token authenticates your bot as a Zoom user, and it calls for `user:read:zak`. An OBF (On-Behalf-Of) token lets the bot join an external meeting attributed to a user who is present, and it calls for `user:read:token`. Both tokens start from an OAuth access token, so match the scope to the token that your bot will request.